# How to brief Claude Fable 5.2 for long coding tasks

Some Claude Fable 5.2 behaviors show up with no change to your code, so a prompt inherited from an earlier model deserves a line-by-line check. These steps match each behavior to something the prompt can address.

1. **State who owns the code.** Anthropic tested Claude Fable 5.2 on small coding tasks with prompts that were silent on ownership. The model tended to build on the structure already there, and it reported nearby problems instead of fixing them.
2. **Define when the task is finished.** On long, multistep jobs, Claude Fable 5.2 can end a turn by listing leftover work, offering to go on, or halting at an ordinary obstacle. Expect more of this at the `low` and `medium` levels of effort, the parameter that controls thinking depth.
3. **Decide what users should hear.** Claude Fable 5.2 may make a long series of tool calls with little user-facing text, and its first call may come without any statement of intent.
4. **Set expectations for subagents.** A subagent is a helper that takes delegated work. The amount of delegation follows from your harness and tasks, and Claude Fable 5.2 hands work off readily in an agentic coding product whose prompts encourage it. That work can be a large share of the session's cost.
5. **Reconsider hard style rules.** Claude Fable 5.2 applies them closely. A strict ceiling on sentence length can leave the prose choppy.

An example brief:

```text
You own the billing module. Fix problems you find there.
The task is done when the migration runs and the tests pass.
Say what you plan to do before your first tool call.
Use subagents only for repository-wide searches.
```